An e-learning company generates full course modules from an outline. On a laptop the Go program works, but on some networks the longest jobs die with no reply at all. The code sends one request with a very large `MaxTokens` value and waits for the complete answer.

The likely cause is an idle connection. While a non-streaming request waits, some networks drop connections that stay quiet for a certain period, so the request fails or times out without any response from Anthropic. For longer-running requests in the Anthropic Go SDK, the streaming Messages API is the option to consider, through `client.Messages.NewStreaming()` in place of `client.Messages.New()`. The guidance for the Claude API is to avoid a large `MaxTokens` on calls that do not stream, so the course generator should stream its long modules.